**When Anthropic rejects your account ID, bucket name, or region**

Anthropic can refuse any of three values that describe a customer-owned Amazon S3 bucket: its AWS account ID, its name, or its region. When that happens while you activate the bucket for Enterprise Frontier Safeguards (in beta), the status code is 400 and the error's `message` explains the next step. Code that branches on `error.details.error_code` finds nothing to match, because this error comes without one. The request in question is the Admin API's External Storage activate request, which asks Anthropic to check your setup.